**How do I see who's in one of our access groups and add someone new, from TypeScript?**

In the Anthropic TypeScript SDK, membership of an RBAC (role-based access control) group is handled by `client.beta.organization.rbacGroups.members`, which is part of the beta namespace. Both of the calls you need take the group's ID as their first argument:

```ts
client.beta.organization.rbacGroups.members.list(rbacGroupID, { ...params })
// -> BetaRBACGroupMembersPageCursor

client.beta.organization.rbacGroups.members.add(rbacGroupID, { ...params })
// -> BetaRBACGroupMember
```

The two methods share one path, /v1/organizations/rbac_groups/{rbac_group_id}/members. Listing sends a GET request to it and gives back a `BetaRBACGroupMembersPageCursor`. Adding sends a POST request to it and gives back a `BetaRBACGroupMember`. The method for adding a member is called `add`, not `create`.